Order matters when you give a self-hosted Claude Managed Agents server the long-lived key for a model gateway on Kubernetes: store the key first, then run Helm. Running `helm upgrade` or `helm install` too early leaves new server pods unable to start until the key is present. The place to store it is the `cma-server-upstream` Secret, which is named differently under `earlierNames: true` in your server values file. In the Docker Compose stack, the equivalent step is passing the variable to the server.